**I'm planning a job that polls the Compliance API Activity Feed. How soon after something happens can I query it, and how long does it stay around?**

An activity, meaning one recorded event in your organization, is queryable within 1 minute of occurring. Two groups can arrive later than that: some `ccr_session_deleted` activities, and Security posture activities. If your job cares about either group, don't treat an absence after one minute as proof that the event never happened.

Retention is 6 years, so an activity recorded today remains available in the feed for that long.